# Recipe: a dependency audit whose findings can be checked

**Goal.** Audit how a codebase uses its third-party libraries with Anthropic's Python orchestration mode example on the Claude API. Its `Workflow` tool runs subtask prompts as parallel subagents, each with a local, unsandboxed bash tool. The steps draw on patterns named in that tool's description.

**1. Scout, then fan out.** The description calls this hybrid a useful default: the main agent looks around inline to discover the work-list, here the libraries in use, and only then distributes it.

**2. Collect structured reports.** Every subagent calls `report_findings` exactly once to end its task. The call requires a `summary` of two or three sentences and a `findings` array, where each item holds a one-sentence `claim`, a `severity` (`high`, `medium`, `low` or `info`) and `evidence`: the file, line or command output that verified the claim.

**3. Mind clipped evidence.** Bash results join stdout and stderr and stop at `TOOL_RESULT_MAX_CHARS`, which is 8000, so a runaway command cannot flood the context window. A clipped result ends with "(truncated at 8000 chars)", meaning a broad `grep` may have shown only part of its matches. A silent command yields "(no output)".

**4. Challenge the claims.** Adversarial verification sends a second wave of agents to test the first wave's findings against the source code. The `evidence` field tells them where to look.

**5. Look for gaps.** A completeness critic is a single agent searching for anything the rest overlooked, such as a library absent from the work-list.

**6. If fixes follow, phase them.** Multiphase sequencing issues understand, design, implement and review as separate workflow calls and reads the results of each before starting the next. Every additional wave multiplies token usage.